Kenji maintains a Ruby application in which Claude calls his own tools, some through Messages requests and some through Claude Managed Agents. He has been writing his own glue code for tools that run asynchronously, and he also wants a permission setting on the custom tools that his agents use.

Anthropic Ruby SDK 2.19.0, released on 2026-12-09, added async tools and Managed Agents custom tool policies. The async tools support came in three pieces: `status` on tool results, the `wait_20261101` tool, and `capabilities.async_tools`.

Managed Agents gained two fields in that release. `async_tools` was added on sessions and on deployments, and `permission_policy` was added on custom tools. Kenji should upgrade to 2.19.0 or later, then look for `async_tools` on his sessions and deployments and `permission_policy` on each custom tool.